**Q: App Attest + Anthropic Human Review off on Claude Platform. Compatible?**

No. App Attest doesn't work in a workspace where Anthropic Human Review is off. Anthropic Human Review is the process in which a small, specialized team at Anthropic reviews what automated safety monitoring finds in prompts and responses, and it's on by default for new workspaces with Anthropic-managed storage.

Check whether a workspace relies on App Attest before an Organization Admin turns review off on the Data retention page. Workspaces that use Enterprise Frontier Safeguards always have review off, so App Attest doesn't work in them either.